**Q: Connector analytics, single day. Which param and what format?**

Use `date` on the Claude API's Get Connector Usage endpoint, `GET /v1/organizations/analytics/connectors`. It is an optional query parameter that selects the day to get connector usage for. The value is a UTC date in YYYY-MM-DD format, and it can be no earlier than 2026-01-01.

```
GET /v1/organizations/analytics/connectors?date=2026-03-15
```

Send either `date` or `starting_date`, which begins a date range, but not both in the same request. Data typically arrives with a 1-day lag, so a very recent day may be refused. Calling the endpoint requires a Claude Enterprise plan and an API key with the `read:analytics` scope.